A regional freight broker checks shipment status by logging into a dozen carrier websites each morning, and its developer has been patching brittle scraping scripts every time a carrier redesigns a page. The broker already calls Claude on Amazon Bedrock's `bedrock-runtime` endpoint and would like Claude to work through those sites itself.

The browser use toolset fits this job. To turn it on, the developer adds an entry of type `browser_toolset_20260801` to the request's `tools` array. For a desktop program rather than a website, the counterpart is the computer use toolset, added with an entry of type `computer_toolset_20260801`.

Two conditions apply on `bedrock-runtime`. The toolsets are offered through the InvokeModel API, and only on select models. Both toolsets run on the same models, so the Amazon Bedrock (`bedrock-runtime`) entry in the browser use tool's availability list answers the model question for either one.